A developer who wants to save a model choice, system prompt, tool list, MCP servers and skills for reuse in Claude Managed Agents (beta) puts them in a persisted config called an Agent. To exchange messages with that configured agent, the developer starts something that points at it, receives a stream of events from it, and feeds it user messages and tool results. That second object is the Session.